`ANTHROPIC_WORKSPACE_ID` produces no request header in the Claude C# SDK when the client authenticates with an API key. Setting it under that condition does not add `anthropic-workspace-id` to outgoing requests. A program that wants the header can send it explicitly with `ClientOptions.ExtraHeaders`, which attaches a header to every request from the client.

```csharp
AnthropicClient client = new(new ClientOptions
{
    ExtraHeaders = new Dictionary<string, string> { ["anthropic-workspace-id"] = "wrkspc_..." },
});
```